A quant developer reviewing a partner plugin for her team opens a short command file about bond valuation and notices that it lists steps but says little about the theory of judging whether a bond is overpriced or underpriced. She wonders where that reasoning is supposed to come from.

In the LSEG Financial Analytics Plugin, part of the anthropics/financial-services repository, each command is backed by a corresponding skill. The `/analyze-bond-rv` command uses LSEG tools for bond pricing, yield curves, credit curves and scenario analysis, and it points to `CONNECTORS.md` for the list of available tools. For domain knowledge on spread frameworks and on rich/cheap assessment, meaning the judgment of whether a bond is expensive or inexpensive, it refers to the plugin's `bond-relative-value` skill. That skill is the place for her to read next.